Your own machine, your CI or your servers are the places to swap an old vault credential, or a whole vault, for a new one in Claude Managed Agents, which is in beta. The reason is an asymmetry inside a `limited` cloud sandbox. The removal can go through and cannot be walked back, since the credential, or every credential in the vault, is unusable afterward. The create call can fail there whichever key signs it. The removal calls that this warning covers are archive and delete.